Task budgets, the advisor tool, and computer use were the three features individually named as supporting Claude Opus 4.8 in its May 28, 2026 release. They fit a broader statement about the launch: Claude Opus 4.8 (`claude-opus-4-8`) came with the same set of tools and platform features as Claude Opus 4.7. A migration guide accompanied the model, covering baseline settings, features, and migration guidance.